One acceptance on Claude Platform covers two different storage situations. For workspaces that write to the organization's own bucket, it provides Enterprise Frontier Safeguards (EFS), the beta Zero Data Retention offering, whose access is limited to eligible organizations that don't process protected health information. For Anthropic-managed storage, it provides Enterprise Data Controls, meaning the choice of a customer-managed key or of switching off Anthropic Human Review. The agreement that grants the pair is the EFS and Enterprise Data Controls terms.